When dragging or clicking an MCP Bundle (MCPB) file no longer installs it in Claude Desktop, and the sanctioned in-app registry is the only place to download extensions, the organization has restricted installs to the extensions it permits. On Team and Enterprise plans, these are the effects of an enabled desktop extension allowlist, which rejects new installs of anything not on the list. Its protection has a limit: someone who tampers with the contents of local MCP files after installing an extension is not stopped by it.